**Resumable Messages availability**

Resumable Messages let one assistant turn pause and continue in a later request using a resumption token. The feature is in beta and is offered on select models. On the Claude API, support covers Claude Opus 4.8 and Claude 5 and later models. That coverage may not carry over everywhere, because a cloud platform might support fewer models than the Claude API does.